A junior lawyer joining a company's legal department wonders why ending a case involves so many questions. Marking it finished and moving on seems enough to her.

The matter-close skill in the litigation-legal plugin of Anthropic's claude-for-legal repository gives its reason in its purpose statement. It says the outcome is "the single most valuable data point the portfolio generates", because the outcome calibrates the risk framework that future matters are judged against. The portfolio is the full set of matters the department owns.

For that reason, the skill captures the outcome structurally, so that the record is useful and not just archived. In practice this means set fields: the resolution type, the resolution date, the final exposure or cost, and the lessons. Running `/matter-close` with the matter's slug, its short identifier, collects each of them.